The international-expansion skill in Anthropic's employment-legal plugin names four functions that a foreign hiring plan must involve, and it attaches a trigger to each one. Tax counsel is always required before the first hire. Finance/Payroll is required before the first paycheck. HR/Total Rewards is required before an offer is made. Outside counsel carries the label "required — do not skip." These triggers appear in Step 3 of the skill's workflow, which is called "Cross-functional triggers."